**Onboarding two teammates onto our self-hosted Claude Managed Agents stack tomorrow, and I want one slide: which component carries which secret?**

Three rows cover it, one for each credential:

| Holder | Credential | Authenticates |
| --- | --- | --- |
| Applications, the `ant` CLI, the admin CLI (`cma-server-admin`) | Server API key | Requests to your server |
| The server (`cma-server`) | Inference credential | Model calls to your inference provider |
| Workers that poll the server | Environment key | One environment's work queue and that environment's sessions |

Two notes fit under the table. Setup generates the server API key. Applications and workers don't need the inference credential, which can be a Claude API key, a cloud provider's credential, or a model gateway's token.